If the API base URL for a Claude Managed Agents dispatcher carries a user name and password before the host, the sandboxes receive that full URL, credentials and all. The dispatcher's errors are a different matter: one that quotes a request URL holds neither value, because the dispatcher omits both from the requests it sends itself. This is how `cma-dispatcher` on Kubernetes handles `ANTHROPIC_BASE_URL`.